**Choosing a capture category by the data you need**

Each kind of content that Claude Desktop on third-party (3P) can export to an OpenTelemetry collector maps to an `otlpContentCapture` category. To see what was passed into a tool, like the query for a web search, list `toolDetails`. Tool output needs traces turned on and the category `toolContent`. The model's response text falls under `assistantResponses`. Inference request and response bodies, always with Claude's extended thinking redacted by Claude Code, come from `rawApiBodies`. Tool output, response text and raw bodies are each captured only up to the content length limit.